**Which Claude Cowork add-on covers marketing work?**

Content creation, campaign planning, cross-channel performance analysis, consistent brand voice, competitor tracking and reports on what's working are all covered in Claude Cowork by one add-on: the Marketing plugin. It is helpful but not required for recapping ad performance. Someone whose admin controls plugins and hasn't made Marketing available yet can still paste the recap prompt into Cowork and run it with no plugin added.